**A podcast search that answers with storage internals**

Listeners ask a podcast network's assistant, built on `claude-haiku-5-5`, to find episodes. The search function hands back everything the backend holds: shard numbers, internal row pointers, encoder settings and upload logs.

Tool results sent to Claude through the Claude API should hold only high-signal information. Bloated responses waste context and make it harder for Claude to extract what matters. Two changes follow. Items are identified by semantic, stable identifiers, such as slugs or UUIDs, instead of opaque internal references. Fields that Claude doesn't need in order to reason about its next step are dropped.

For this assistant, the next step is recommending or queuing an episode, so each hit can shrink to:

```json
{"slug": "deep-sea-mining-explained", "title": "Deep-Sea Mining Explained", "minutes": 42}
```

On the Messages API, this trimmed data is what the application returns in the `tool_result` block.